**Decision guide: personal account or work or school account for Microsoft 365 in Claude**

Claude's Microsoft 365 connector accepts two kinds of Microsoft account, and one account can be connected at a time. Three questions settle the choice.

**Which Claude plan are you on?** The personal option exists on Free, Pro, Max and Ultra plans. It accepts accounts such as Outlook.com, Hotmail, Live or MSN, connects Outlook and OneDrive, and needs no admin to set it up. Team and Enterprise plans aren't shown this option.

**Is your own mail, calendar and OneDrive enough?** If so, a personal account fits. Claude can analyze OneDrive files without a manual upload, consolidate information from scattered file locations, and analyze trends across several documents. In Outlook email it searches threads and filters messages by date, sender, subject and other criteria. In Outlook Calendar it reviews attendee information and content and analyzes scheduling patterns.

**Do you need anything on this list?** None of the following comes with a personal account:

- SharePoint and Teams
- Meeting summaries
- Inbox rules and automatic replies
- Shared mailboxes or shared calendars
- Finding times when other people are free

File search on a personal account is limited to your own OneDrive plus shared items that you've added to it, so shared drives and team sites are excluded.

Consider an assistant who handles a manager's inbox through delegation. A work or school account serves that person, because Claude can search shared mailboxes to which the user has delegate access. Both full access and folder-level delegation count, including the case of seeing only the other mailbox's inbox. Any shared mailbox that opens for the assistant in Outlook is searchable by Claude.